**Planning exercise: how many date windows does a quarter take?**

A company has one parent organization and two child organizations. It wants daily Claude cost for January through March 2027 (90 days), broken down by a `cost_code` tag that includes the tags on chats and sessions. The cost endpoint is in beta under the header `analytics-usage-cost-2026-08-24`.

*Step 1: keys.* Tags belong to each organization, so the parent organization's key gets a `400` error if it groups or filters by a project tag or by a chat and session tag. Everything below runs twice, once with each child's Analytics API key.

*Step 2: the tag form.* Chat and session tags are included when `claude_apps` replaces `claude_project`:

```
group_by[]=tags.claude_apps[cost_code]
```

A filter such as `tags[claude_apps][cost_code][]=CC-4410` would select a single code. Its key and value are in the URL and can appear in request logs, while grouping exposes only the key there.

*Step 3: windows.* The count depends on what joins the tag in `group_by[]`.

| Grouping | Longest daily range | Windows per child |
| --- | --- | --- |
| The tag alone | 31 days | 3 |
| Plus `claude_project_id` | 31 days | 3 |
| Plus `tags.claude_project[team]` | 3 days | 30 |

With `claude_project_id`, `time_bucket_width` has to be `1d` or unset, which suits a daily report. With any second tag, a project tag included, the limits for grouping with another dimension take over, and the range drops to 3 days. The two tags use two of the five tag slots and none of the five dimension slots.

The totals are 6 windows for either of the first two plans and 60 for the third.